**Self-test: getting started with Claude in Amazon Bedrock**

Try each question before reading its answer.

**1. A codebase calls `InvokeModel` and `Converse`. Which Amazon Bedrock endpoint does it use?**

It uses `bedrock-runtime`, which is covered under the name Claude on Amazon Bedrock. Claude in Amazon Bedrock is the Messages API, and its endpoint is `bedrock-mantle`.

**2. A laptop has no AWS CLI. Does that block the use of Claude in Amazon Bedrock?**

No. The AWS CLI is an optional aid for credential management. The requirement is an AWS account in which Amazon Bedrock model access is enabled for the Claude models that will be called.

**3. An engineer signs in through the company's identity provider and assumes an IAM role at 8:00. What is the latest time that the session can still be running?**

The answer is 20:00. IAM assumed roles provide identity-federated access with a maximum session of 12 hours. After the role is assumed, AWS STS issues temporary credentials, and the engineer signs requests to Claude in Amazon Bedrock with them.

**4. A developer has a bearer token, the credential that replaces request signing. How does the Anthropic client SDK receive it?**

The developer puts it in the `AWS_BEARER_TOKEN_BEDROCK` environment variable:

```bash
export AWS_BEARER_TOKEN_BEDROCK="<token>"
```

**5. A team wants to run agents on Amazon Bedrock. Which product should it look at?**

It should look at Claude Managed Agents for Amazon Bedrock.